Members of an organization can have Chat and Cowork unified turned on, which places Cowork's features inside claude.ai chat. The Claude platform's beta organization Analytics API has a dedicated object for how a plugin was used in Cowork sessions recorded under that setting. The condition matters: it covers sessions from periods when members had the feature on. That object is `BetaAnalyticsPluginChatCoworkUnifiedMetrics`.